On Claude Platform on AWS, the beta Retrieve a Memory endpoint fetches one memory from a memory store at a regional `aws-external-anthropic` host. The curl request is signed with AWS SigV4 using an access key ID and secret access key, sends a session token, and names the workspace in the `anthropic-workspace-id` header:

```bash
curl https://aws-external-anthropic.$AWS_REGION.api.aws/v1/memory_stores/$MEMORY_STORE_ID/memories/$MEMORY_ID \
    -H 'anthropic-version: 2026-10-21' \
    -H 'anthropic-beta: agent-memory-2026-07-22' \
    --aws-sigv4 "aws:amz:$AWS_REGION:aws-external-anthropic" \
    --user "$AWS_ACCESS_KEY_ID:$AWS_SECRET_ACCESS_KEY" \
    -H "x-amz-security-token: $AWS_SESSION_TOKEN" \
    -H "anthropic-workspace-id: $ANTHROPIC_AWS_WORKSPACE_ID"
```